**`#compact_before_next_turn` and tool changes (Anthropic Ruby SDK)**

`#compact_before_next_turn` (`compact-2026-09-04` beta) schedules a summary that replaces the messages of the Anthropic Ruby SDK's beta tool runner. A change made on the same turn with `#add_tools` or `#remove_tools` (`inline-tools-2026-09-15` beta) goes out with the compaction request, unless the run has ended, and those tools stay added or removed for the runner afterward. Rarely, a compaction response comes back without `tool_changes` although the summarized messages added or removed tools. The model then goes back to the tools in `tools:`, undetected by the runner. Call `#add_tools` / `#remove_tools` again after that compaction if you need the change restored.